A custom-tool orchestrator for Claude Managed Agents is a client, not a server. `agent.custom_tool_use` events arrive on the SSE (server-sent events) stream that it already holds open with your Anthropic API key. `user.custom_tool_result` events go back through `events.send()` under the same key. Running tools on your host this way exposes no public endpoint, and nothing unauthenticated is listening for requests.